A community garden's newsletter tool has Claude turn uploaded photos and notes into an HTML page. The editor is asked to approve trial grades for layout, but she has seen only scores and never the pages themselves.

She cannot sign off yet. In the build-eval workflow for Claude-powered apps, grading is approved only by someone who has read its raw material. Case artifacts, meaning input PDFs or images, generated HTML, SVG or plots, and files the model wrote, must be viewable before sign-off is requested. The method depends on the form of `report.html`. In the full viewer, the developer fills the `attachments` slots, and the photos and pages render in the Transcripts tab. With the lite report, the developer names the artifact paths in the handover message so that the editor can open the files herself.